**What the Adobe Customer Journey Analytics plugin does in a conversation**

The Adobe Customer Journey Analytics plugin for Claude supports three activities that its Claude marketplace listing names together. Users can pull metric data, they can create and manage segments and calculated metrics, and they can get instant answers directly in the Claude conversation. As the listing describes it, the plugin therefore covers both retrieving data and creating or managing two kinds of component.